**Does a phone browser count as mobile in Inference hooks?**

*I'm trying to work out which kind of app a request came from, and a chat from my phone's browser wasn't labeled mobile.*

That is `"web"`. In Inference hooks (Claude Enterprise only), `source.client` tells your AI security server the kind of app:

- `"mobile"`: a phone or tablet app.
- `"desktop"`: a desktop app.
- `"web"`: a browser page, including on a phone.
- `"cli"`: a command-line tool.
- `"ide"`: a code editor extension.
- `null` or absent: the app is unknown or none of these.

On prompt frames and tool call frames, the value normally reflects the app that sent the user's latest message. On a file frame, it reflects the app that uploaded the file.